**Q: Is there a hands-on way to test how faithfully an AI reports a regulation?**

Claude Academy's AI Fluency for Small Businesses course offers one as a stretch goal in its policy and legislation tracking exercise. After the AI has summarized a regulatory topic for you, choose one key claim from the summary, such as a specific fee, deadline or threshold. Ask the AI to track down the original source for that claim.

The next step is yours: go and verify it yourself instead of accepting the AI's citation. Finally, compare the original with what the AI told you, and judge how accurately the AI represented it.